Oluwaseun deploys Claude Code rules to Windows PCs centrally, but half his developers work in Linux under WSL. He has been copying the same rules by hand into each Linux environment and would like to stop.

The managed setting `wslInheritsWindowsSettings` fits this case. It has Claude Code on WSL read managed settings from the Windows policy chain, where HKLM and the Windows managed settings file rank above `/etc/claude-code`, and HKCU ranks below it.

```json
{
  "wslInheritsWindowsSettings": true
}
```

Placement matters. Claude Code honors the key only in the HKLM registry key, or in a managed settings file or drop-in under `C:\Program Files\ClaudeCode\`. Writing to either location requires Windows admin rights. Oluwaseun should keep his actual rules in the Windows sources too, since a source holding only this key doesn't count as a policy source.